Midway through a long refactor, a developer knows his app will be broken between steps and doesn't want Claude taking screenshots and checking for errors after each edit. That behavior is auto-verify in the Code tab of the Claude Desktop app, and it's on by default. To disable it for this project, he adds `"autoVerify": false` at the top level of `.claude/launch.json`:

```json
{
  "version": "0.0.1",
  "autoVerify": false,
  "configurations": [
    {
      "name": "my-app",
      "runtimeExecutable": "npm",
      "runtimeArgs": ["run", "dev"],
      "port": 3000
    }
  ]
}
```

He can instead turn off **Auto-verify changes** in the Browser pane's **⋯** menu, opening **More settings** in that menu if the option isn't shown. The preview tools remain available afterward, so he can ask Claude to verify whenever the refactor reaches a stable point.